A solo developer making a storytelling tool generates a large volume of drafts and worries about both cost and how natural the prose sounds. He asks what another content company picked for its everyday writing.

Pressmaster, which turns interviews with founders and executives into thought leadership content, used Claude Sonnet 4.6 for the bulk of its content generation. In Anthropic's case study, CEO Raoul Plickat gave the reason: "it provides a strong balance between quality, speed, and cost efficiency, and it performs extremely well in creative and narrative contexts." That is Plickat's assessment of Claude Sonnet 4.6 in Pressmaster's work. It names two grounds, the trade-off among quality, speed and cost and strength in narrative writing. Pressmaster sent heavier reasoning tasks, such as research agents, to Claude Opus 4.6.